**The append-only rule for Claude Fable 5.1 message arrays**

Append-only history means that each Claude API request repeats the previous one and adds new turns at the end. With Claude Fable 5.1, every assistant turn goes back exactly as returned, thinking blocks included. The API's prefix check passes a thinking block only while the system prompt, the tool list and every earlier message are unchanged. A failed check might or might not produce a 400 error.

```python
# Python SDK: store the reply untouched
messages.append({"role": "assistant", "content": response.content})
```